**Stray characters that survive the Claude Code update**

Sometimes `>0q` at startup or `>4m` after exit still shows up on Claude Code v2.1.301 or later. The next question is whether the terminal's VTE library predates version 0.53. The threshold to remember is `5300`: on a terminal built on VTE, any lower value means the library is older than 0.53, and you should update or switch terminals to get VTE 0.53 or newer. Read the value by running `echo $VTE_VERSION` in the terminal's shell.